Priya reviews code for a desktop writing assistant. A colleague's pull request names the skill-loading tool `open_playbook`, and Priya is about to reject it because the Model Context Protocol (MCP) proposal she read calls that tool `read_skill`.

She can approve the name. SEP-2640, the MCP Skills Extension (created 2026-04-23, status Final), defines how servers deliver Agent Skills, which are directories containing a `SKILL.md` file of workflow instructions. Its Implementation Guidelines are recommendations for interoperable implementations and are not part of the normative specification. The host integration they sketch is illustrative, and a host application may structure its tools, naming and routing to suit its own architecture.

What Priya should check is the stated goal: a skill served over MCP goes through the same loading and reading mechanics as a skill on the filesystem, while remaining tagged with its origin.